**A 409 when adding a vault credential**

A 409 response while adding a credential to a vault, the credential store of Claude Managed Agents (beta), is what a duplicate key produces. An active credential in the same vault already uses the value. The field to check depends on the credential type: environment-variable credentials collide on `secret_name`, and MCP credentials collide on `mcp_server_url`. Only active credentials count toward this uniqueness rule.